Drafting a test list for a florist's card-message writer on the Claude API, a developer deleted two ideas without comment, ignored one the shop owner had asked about, and struck another because a locally stored chart marked it unsupported.

The measured latency search for the Claude API is stricter about its list of levers, or speed changes. It takes in every lever that fits the workload's shape, anything the user named, and any newer lever, so the owner's idea goes back in. Each excluded lever gets its own line with the reason beside it, so the two silent deletions need written reasons. The struck idea can be marked "not available" only after that lever's documentation page has been fetched and confirms it, never from a cached availability table alone. A skip is the one decision the eval never gets to correct.